Is there a Claude API resource that can only be reached through an SDK or raw HTTP? No. Anthropic ships a command-line tool that maps every resource to its own shell subcommand, which lets someone inspect an agent or list files at a prompt without writing application code. That tool is the Anthropic CLI, and its executable is called `ant`.